A theater production manager, Ines, has the next show's schedule in her head as a tangle of rehearsals, set builds, and costume fittings. She thinks best by talking, and she needs the whole crew to see who does what by when.

Claude Whiteboards, which Anthropic launched in beta on November 10, 2026, is a shared board where a team brainstorms with Claude. Ines can talk through her messy plan out loud, and Claude can turn it into a board with a timeline, owners, and dates. She and the crew can then collaborate on it in real time.

The board also suits a look back after closing night. Anthropic gives the example of a retro meeting, a team's review of finished work: everyone adds their notes, and Claude can group them by theme and draft the action items for each person.